"Never use bullets, headers or bold" has sat in a phone-plan comparison chatbot's prompt since an earlier model buried every answer in lists. Now that the bot runs on Claude Fable 5.1, a shopper who asks about four plans gets prices, data caps and roaming terms packed into unbroken paragraphs.

The old rule corrects a habit this model doesn't have. Earlier models overused bullets and bold in chat. Claude Fable 5.1 tends the opposite way: it uses bold less, and it is less likely to reach for headers, lists, or quotation marks.

The developer has two options. One is to delete the anti-formatting language from the prompt. The other is to replace it with a rule that says when specific formatting is appropriate, for example allowing lists when asked or when content is multifaceted enough that they help with clarity.